# Counting plugin installs and active sessions in Claude Code telemetry

Two fleet questions map to two Claude Code OpenTelemetry events. To see how many sessions each plugin is active in, an administrator counts an event emitted per enabled plugin when a session starts: `claude_code.plugin_loaded`. To see what is being installed and from which source, the event to read is `claude_code.plugin_installed`. Both reach the organization's own backend after an exporter is set up. By default, plugins outside official-tier marketplaces that aren't built in appear without their real names.